An in-house counsel at a logistics company finds that a community skill needing an outside integration was refused, even though its publisher is on her approved list. One thing to check in the `legal-builder-hub` plugin (anthropics/claude-for-legal) is the `connectors:` field of `allowlist.yaml`, which holds approved MCP server URLs. The `cold-start-interview` skill leaves it empty unless the user provides a list.

In restrictive mode, the fail-closed setting that the skill keeps for in-house teams, an empty list means skills declaring any connector are refused. The interview warns about this during setup with the prompt: "Restrictive mode needs a connector allowlist — paste approved MCP server URLs, or I'll leave it empty and skills declaring any connector will be refused." The file to inspect is `~/.claude/plugins/config/claude-for-legal/legal-builder-hub/allowlist.yaml`.